Yesterday's access-record check at a concert-venue seating company passed. Today each fresh record fails with the same complaint about a hash mismatch, and someone proposes deleting the tool's saved progress.

The tool is `axt-verify`, Anthropic's verifier for the Access Transparency transparency log (beta). When all new events fail at once with inclusion proofs that do not reproduce the signed root hash, the first question is whether the newest release is installed, since an older one may not rebuild the log's newest leaf version (entry format). If it is not:

1. Copy the state file, and keep the copy and the output.
2. Install the newest release with Go 1.27 or newer.
3. Run it on the original `--state` file.

```bash
go install github.com/anthropics/axt-verify/cmd/axt-verify@latest
```

If the newest release was already running, or failures remain afterward, it is a security finding to report to the Anthropic account representative or Anthropic support.